**Shortest path from file ID to printed summary**

*I've done this in other languages, so skip the theory. Given an uploaded PDF, what's the Rust code to get `claude-opus-5-6` to summarize it and print the answer?*

With the Anthropic Rust SDK, build one user message holding two blocks, the file and your question, and send it through the Messages API:

```rust
use anthropic::types::messages::{ContentBlockParam, DocumentBlockParam};

let question = MessageParam::user([
    DocumentBlockParam::from_file_id(&file.id).into(),
    ContentBlockParam::text("Summarize this report."),
]);
let params = MessageCreateParams::new("claude-opus-5-6", [question], 16000);
println!("{}", client.messages().create(params).await?.text());
```

`file` is the value returned earlier by the Files API call `client.files().upload(...)`. The document block points at it by ID, and the text block carries the instruction. `MessageCreateParams::new` assembles the request, `client.messages().create(params)` sends it, and `.text()` on the response gives the text to print.